**A PowerShell script for a Claude Code MessageDisplay hook**

This MessageDisplay script, saved as `.claude/hooks/plain-display.ps1`, strips markdown from Claude Code's displayed replies on Windows:

```powershell
[Console]::InputEncoding = [Console]::OutputEncoding = [Text.UTF8Encoding]::new($false)
$batch = [Console]::In.ReadToEnd() | ConvertFrom-Json
$text = $batch.delta -replace '\*\*', '' -replace '`', ''
@{
  hookSpecificOutput = @{
    hookEventName = "MessageDisplay"
    displayContent = $text
  }
} | ConvertTo-Json
```

The first line reads and writes UTF-8 so non-ASCII text stays intact. The second parses the batch from stdin, and the third removes bold markers and backticks from `delta`. The remaining lines emit the result as `displayContent` through `ConvertTo-Json`.